**OpenSSH client requirement for Claude Desktop**

The OpenSSH client, meaning the `ssh` and `ssh-keygen` programs, is required on each device that uses SSH remote sessions in Claude Desktop. For that client to make the connection to the remote host, it must be OpenSSH 7.6 or later. The 7.6 minimum isn't enough on Windows, where devices need a newer version of OpenSSH.